**Q: Attaching a memory store to a session is a memory operation, so it takes the `agent-memory-2026-07-22` header, correct?**

No, use `managed-agents-2026-04-01`. In Claude Managed Agents, attaching a memory store (a beta collection of text documents that persists across sessions) goes through a session endpoint, and session endpoints use the `managed-agents-2026-04-01` beta header. The endpoint decides the header, even though memory is involved.

`agent-memory-2026-07-22` belongs on memory store calls, apart from Amazon Bedrock, where those calls also use `managed-agents-2026-04-01`. On the Claude API, a program that creates a store and then attaches it therefore sends `agent-memory-2026-07-22` on the create call and `managed-agents-2026-04-01` on the session call.